During a tidy-up, an operations engineer loops over a list of Claude API environment IDs and adds an ownership tag to each. Most calls succeed, but a few older entries fail with HTTP 400, even though the request body is identical.

Those entries may have been archived. The Claude API's beta Update Environment method, `POST /v1/environments/{environment_id}`, refuses to change an archived environment. It returns HTTP 400, and the value of `error.details.error_code` in the response body is `environment_archived`.

Other failures of this method share status 400, including `invalid_config_type_change` and `organization_on_hold`, so the status alone does not identify the cause. His script should read `error.details.error_code`, and when it equals `environment_archived`, log the ID and skip it, because an archived environment cannot be updated.